**An approved tool call doesn't run in Claude Code with `--permission-prompt-tool`**

A permission prompt tool can intend to allow a call and still see it go unexecuted. Claude Code has to be able to read the answer from the tool given to `--permission-prompt-tool`, and when it can't, the waiting call is not run, whatever the answer said. The message for this situation is `Permission prompt tool returned an invalid result. Expected a single text block param with type="text" and a string text value.`